The parent channel's identifier, which carries the `slch_` prefix, is available as a read-only string in Anthropic's Terraform resource for Claude Tag Slack channels. The guest policy, instructions and model schemas under the `sources` attribute each include a place for it. In `anthropic_beta_claude_tag_slack_channel`, that place is the `slack_channel_id` attribute of the `slack_parent_channel` block.

```text
sources.model.slack_parent_channel.slack_channel_id
sources.guest_policy.slack_parent_channel.slack_channel_id
sources.instructions.slack_parent_channel.slack_channel_id
```